The Enterprise Admin API key scopes page lists the APIs that a Claude Enterprise organization reaches with an Enterprise Admin API key, and every API on that list takes this kind of key. The Admin API and the Compliance API are among those that take it. What the key can do is set by the scopes it holds. Like any Admin API key, it manages and reports on an organization and can't be used to call Claude.